**Q: We're switching registries for our Claude Agent SDK Kubernetes hosting cookbook deployment. Re-running the `sed` loop over the manifests with the new `$REG` should cover it, shouldn't it?**

No, that alone won't repoint the agent pods. The gateway spawns them using `AGENT_IMAGE`, which it reads from the `agent-config` ConfigMap, and the substitution `sed "s|REGISTRY_URL|$REG|g"` only rewrites the manifests. When `$REG`, the image registry path, changes, recreate `agent-config` as well. The cookbook defines it with this command:

```bash
kubectl -n claude-agent create configmap agent-config \
    --from-literal=AGENT_IMAGE=$REG/agent:latest \
    --from-literal=STANDBY_POOL_SIZE=2
```